**Q: I see two different procedures for getting a customer onto Enterprise Frontier Safeguards. How do I know which is ours?**

It depends on what Anthropic told your platform. The standard Enterprise Frontier Safeguards (EFS) path begins with three steps: check that the customer is eligible, create and mark their user profile, and wait for Anthropic's approval. It relies on the eligibility list and the matching script.

If Anthropic told you that your customers apply directly, follow the path for customers who apply to Anthropic. It replaces those steps 1–3, and neither the list nor the script is needed. On that path, accept the EFS terms during setup even if you already accepted the zero data retention (ZDR) terms. Without such word from Anthropic, use the standard path.